# Glossary: four terms that decide whether a Claude Tag Bundle update succeeds

These entries apply to the Claude Tag API, which is in beta and limited to Claude Enterprise organizations. A Bundle holds instructions, repositories, plugins, credentials and domain entries.

**Added plugin.** A plugin in an Update Bundle Plugins request that the Bundle doesn't already hold. Only these are checked, on eight points: owner, marketplace, approval, content scanning, group settings, plugin setting, marketplace default and skills. One failure returns `400` with `plugin_not_available`, and the request stores nothing. Organizations with restricted changes might not be able to add any.

**`not_available`.** A plugin setting whose effect depends on its origin. It blocks an addition when an administrator set it on the plugin, or set it as the marketplace's default and the plugin has no organization-wide setting. It doesn't block one when it appears only because nobody chose a setting.

**Former name.** A name that a repository held before a rename on GitHub. If another repository took it and you may add that repository, a repository update accepts the name in cases that include these: the request also has the renamed repository's current name; the list changed after the rename, so the Bundle stores the new name; or the name is the middle one of two renames with no stored-name update between them. The new holder gets access, and an omitted renamed repository is removed.

**Distinct entry.** The unit of the 1,000 cap on a repository list that you add to; `owner/*` is one entry. Going over returns `400` with `repository_limit_exceeded`. A longer list filled in claude.ai can be read, sent back and shortened, but an addition requires reaching 1,000 in the same request.